**When a business uses a different CRM, accounting tool or payment processor**

A business may find that its CRM, accounting software or payment processor differs from the ones named next to a skill it wants to run. Those names are starting defaults, and the skill can be pointed elsewhere. The swap happens when customizing Claude's Small Business plugin, available on Pro, Max, Ultra, Team and Enterprise plans: the user directs the skill to the tool actually in use, and it pulls its data from there.